A MYOB or Zoho Books close proceeds directly to matching processor settlements by CSV, without first looking at a bank feed. The reasons given are that MYOB has no bank side and that Zoho Books offers balances without a list of bank transactions. Ledgers whose bank feed has a reconciled state do get the bank-feed check first: normally Xero, and QuickBooks if its connector exposes bank-feed lines. This split is laid out in month-end-prep, a skill in Anthropic's small-business plugin.